A neighborhood choir's admin assistant gained a function that emails all members. In testing, a vague request about rehearsal times sent a real message to eighty people, and the developer had expected some pause before the function fired.

The app uses the tool runner (beta) from the Claude SDKs, which executes tool functions automatically whenever Claude requests them. That is convenient for lookups and risky for tools with side effects, such as sending emails, modifying databases or making financial transactions.

Two safeguards apply. Validate the inputs that Claude supplies, for instance the recipients, before acting on them, and gate destructive operations behind human approval. The manual agentic loop is the recommended place for approval, with the check inline before the function is called. Code that stays on the tool runner has to gate in the way its SDK supports, which differs by language.